# Worked Example: Writing Trigger Scenarios for a Plugin Agent

A developer is adding an agent, an autonomous subprocess for multi-step tasks, to a Claude Code plugin. The agent-development skill in the plugin-dev toolkit (GitHub repository anthropics/claude-plugins-official) advises concentrating on two things so that the agent can operate autonomously: triggering conditions that are clear and a system prompt that is comprehensive.

The developer begins with the skill's minimal agent template:

```markdown
---
name: simple-agent
description: Use this agent when [condition]. Typical triggers include [trigger 1] and [trigger 2]. See "When to invoke" in the agent body.
model: inherit
color: blue
---

You are an agent that [does X].

## When to invoke

- **[Scenario A].** [Description.]
- **[Scenario B].** [Description.]

Process:
1. [Step 1]
2. [Step 2]

Output: [What to provide]
```

**Naming the triggers.** The skill's implementation workflow calls for between two and four trigger scenarios, named in prose in the `description` field. This template has slots for two, which is the lower end of that range.

**Detailing the triggers.** Each scenario named in the description is then expanded under the "When to invoke" heading in the body. The developer replaces Scenario A and Scenario B with prose bullets that say what the situation looks like and what the agent should do.

**Completing the system prompt.** The text below the frontmatter is written in the second person. The developer fills in the role, the process steps and the output.

**Checking the result.** Two utility scripts are listed in the skill's `scripts/` directory. The structure of the agent file is checked by `validate-agent.sh`, while `test-agent-trigger.sh` tests whether the agent triggers correctly.